The GrowSurf plugin, according to its Claude marketplace listing, lets Claude handle six kinds of work on referral and affiliate programs. Claude can set up a draft program, configure rewards and manage participants. It can also track referrals and affiliate sales, read analytics, and troubleshoot referral tracking. These capabilities are the listing's description, and the same page notes that Anthropic cannot verify that a developer's tools will work as intended.